**Setting up a fresh GCP project for customers who failed the ZDR eligibility check. Link it in the Verification Portal first, then email Anthropic?**

Reverse that order. On Claude Models on Google Cloud (Google managed), zero data retention (ZDR) can cover any project linked to your company, so linking early risks giving ZDR to end customers who aren't eligible.

A new project is the right choice for requests that shouldn't get ZDR, such as ineligible end customers calling models covered by your Platform Zero Data Retention terms. Then:

1. Configure the project to meet the 30-day data retention requirement of the models it uses.
2. Ask your Anthropic account team to keep ZDR off that project.
3. Leave it unlinked in the Verification Portal until they confirm.